**Chat** conversations in Claude lack the **Permission mode** setting when the message box shows both **Chat** and **Cowork**. In a conversation you start in **Chat**, Claude follows the Microsoft 365 connector's **Tool permissions** instead. Those are the per-tool choices, such as **Needs approval** or **Blocked**, found by going to claude.ai/customize/connectors/yours and selecting **Microsoft 365**.